**How to code a supplier invoice that covers several jobs**

In the trades, one supply-house invoice covering three jobs is normal. The coding rules of the ap-processor skill, part of Anthropic's small-business plugin, call such invoices the most common source of bad margin data. They give Claude this procedure.

1. **Check the lines for job references.** Many suppliers print the job name or the purchase order (PO) on each line. When they do, split the invoice by line.
2. **Use the owner's allocation when one is given.** Record it, so that the same vendor gets the same treatment next time.
3. **Do not divide evenly as a default.** An even split across three jobs is a fabricated allocation, and it surfaces later as a margin number nobody can explain.
4. **If the split is genuinely unknown, choose one job.** Code the whole bill to the most likely job, flag it as unsplit, and say so. A flagged single-job coding can be fixed, whereas an invented three-way split looks correct and never gets revisited.

Two kinds of charge need their own handling. Freight on materials for a job is job cost and is coded with those materials, because freight parked in overhead hides what the job really cost. Sales tax on a resale purchase gets flagged, since the owner may be paying tax they are exempt from.